A data engineer, Kwame, plans to store snapshots of Slack channel configurations in a database table and is sketching the columns before he has run a single request.

He can base the sketch on the example 200 response of Claude Tag's Get Slack Channel endpoint, `GET /v1/organizations/claude_tag/slack_channels/{id}`, a beta organization endpoint of the Claude API. That example has seven top-level fields: `id`, `created_at`, `updated_at`, `settings`, `slack`, `sources` and `type`. The `type` field is set to `"slack_channel"`. Both `created_at` and `updated_at` appear as timestamps such as `"2019-12-27T18:11:19.117Z"`. The remaining three, `settings`, `slack` and `sources`, are nested objects, so Kwame has to either flatten them into extra columns or keep each as JSON.